**Pass rate on my Claude app eval went from 72% to 80%. 25 cases, each run twice. Real gain?**

You can't tell from that eval. The noise floor of a pass rate, the movement you can see from chance alone, is approximately `1/sqrt(n·reps)`, with `n` the number of cases and `reps` the repetitions per case. In Python:

```python
from math import sqrt

n, reps = 25, 2
print(1 / sqrt(n * reps))  # about 0.14
```

That is about ±14 points, and your eight-point change sits inside it. Because the product `n·reps` is under a square root, halving the noise takes four times as many runs. The formula is an approximation, and it applies to pass rates.